**Post-incident review: the alert that logged no status code**

*Summary.* A Go service that calls the Claude API through the Anthropic Go SDK lost outbound network access. Its calls to `client.Messages.New()` failed, and its error log showed neither an HTTP status nor a request ID.

*What the code assumed.* The handler treated every failure as an `*anthropic.Error`. The SDK returns that type when the API answers with a non-success status code, and the value carries the `StatusCode`, the `*http.Request`, the `*http.Response`, the JSON of the error body and the `RequestID`. During this outage the API never answered, so `errors.As` found no match and the logging branch was skipped.

*What the error was.* Failures that don't come from the API have other types. When the SDK can't connect, `errors.As` can find a `*url.Error`, and that error might wrap a `*net.OpError`.

*Why each failure surfaced late.* With default settings, the SDK retries certain errors up to two times, for three attempts in total. Connection errors are on the retry list for most methods, including `client.Messages.New()`, alongside timeouts, 408, 409, 429 and 5xx statuses. Some create methods are retried in fewer cases, but this service used none of them.

*Fix.* The handler now tests for both types.

```go
if err != nil {
	var apierr *anthropic.Error
	var urlErr *url.Error
	switch {
	case errors.As(err, &apierr):
		println("API error, request ID:", apierr.RequestID)
	case errors.As(err, &urlErr):
		println("transport error:", urlErr.Error())
	default:
		println("other error:", err.Error())
	}
}
```

The API check comes first, and a default branch catches anything that matches neither type.